An associate general counsel is short on time and considers stopping the setup of his contract-review tool once he has described his standard terms aloud, skipping the request for real agreements. Anthropic's cold-start-interview skill, part of the commercial-legal plugin in the claude-for-legal GitHub repository, treats that request differently. It says of Part 4, where Claude collects seed documents (the team's templates and recently signed agreements), "This is the most important part." The stated goal is to see positions in the wild: what the team actually signs, as well as what it says its standard is. His spoken answers give Claude only the stated standard. The signed agreements show the terms his company accepted in real deals.